**Decision guide: what tax-prep does with the state of the books**

Step 1 of the tax-prep skill, part of Anthropic's small-business plugin in anthropics/knowledge-work-plugins, runs the `month-end-prep` skill before any tax figure is computed. The skill treats this order as mandatory, since an estimate drawn from unreconciled books is one the owner will send to the IRS.

**Which periods are in scope?** In `quarterly` mode, the scope is year-to-date through the last completed quarter. In `1099` mode, it is the full tax year.

**Is each month already closed?** Closed means reconciled, with no open flagged items and a packet produced. The skill's rule is "Verify before you re-close."

- *Already closed:* verify only. Claude is to confirm that the reconciliation stands and that nothing was posted after the close, then say so in one line.
- *Not closed:* run the close for the open periods, with the Step 6 sign-off gate of `month-end-prep` still in force.
- *Partially closed:* close only the open months and verify the others.

Step 1 yields reconciled year-to-date net income, reconciled vendor and contractor payment detail, and a list of anything unresolved.

**Is anything still open?** A gate stands before Step 2, the tax calculation. Nothing is calculated until the books in scope are settled, and Claude is told to name the open items and their effect on the tax number. The skill's sample wording is: "Eleven transactions are still uncategorized, totalling USD 6,800. Until those are coded, your estimate could be off by roughly USD 1,500 either way. Categorize them, or tell me to proceed and I'll state it as an assumption."

**Does the owner proceed anyway?** Then the open items appear in the deliverable as a stated assumption, not as a footnote.